**Granting network access one need at a time**

Take a Claude Managed Agents job that installs a library, posts through a Slack MCP server and reads one known website. Each need has a matching setting in the environment. Package installation is covered by `allow_package_managers: true`, the declared MCP server by `allow_mcp_servers: true`, and the website by an entry in `allowed_hosts`. A job lacking one of these needs leaves that setting out. All three belong to the networking mode called `limited`.